Someone mocking up an onboarding flow who can't decide which direction to take will get further by comparing concrete alternatives than by guessing at one. Comparison is much faster, so the recommended move is to request two or three options in the conversation, with a message such as "Show me 3 options for this screen." This practice is called asking for variations, and it is one of the tips for best results in Claude Design, where Claude builds visual work on a canvas beside the chat.